**What goes on the cover page that the clinical-trial-protocol skill generates, and where does it sit in the document?**

The title page, also called the protocol cover page, appears before Section 1. Step 2 (Clinical Protocol Foundation) of the clinical-trial-protocol skill in anthropics/healthcare asks for a formal page similar to industry-standard protocols, such as those of pharmaceutical companies. It has seven parts, in this order:

1. Metadata table
2. Protocol identifier
3. Confidentiality statement
4. Sponsor information
5. Full title
6. Regulatory identifiers
7. Footer

The footer carries the protocol identifier with its version and date, plus a confidentiality marking such as "Confidential". Labels like **SPONSOR:** and **TITLE:** are set in bold, with blank lines between major sections for readability.